Out of the box, the sample key policy for customer-managed encryption keys (CMEK) on Claude Platform on AWS lets only the workspaces whose compartment IDs you list encrypt and decrypt with the key. If you'd rather have all workspaces in the AWS account use it, one entry comes out and one stays. Keep `ArnLike`, and remove `StringEquals`, the entry that holds the compartment IDs.